**Add from GitHub: steps in a Claude chat**

**Add from GitHub** puts a repository into a Claude conversation through the GitHub integration. It requires a GitHub account already connected to Claude.

1. Select **+** at the lower left of the message box.
2. Select **Add from GitHub**.
3. Search the repositories you have access to, or paste a repository URL.
4. Select **Add repository**. Claude adds the repository's URL to your message.
5. Send your question.